An IT administrator at a veterinary group, Hannah, sees a checkmark next to a connector's name in Claude's Connectors Directory. She plans to record it in her notes as "security audited by Anthropic."

The checkmark marks a Verified connector, and her note would overstate it. Verified means Anthropic tested the connector's tools for quality and compatibility, and the connector met the Software Directory Policy requirements at the time of review. That is a closer review than a Community connector receives. It is not a security audit, and it does not guarantee how the connector will perform. The developer operates the connector and controls its tools, and those tools can change after the review. An accurate note reads: tested for quality and compatibility, met policy when reviewed, tools still controlled by the developer and able to change.